The Windows Meeting SDK deployment guide is a reference file in the partner-built Zoom plugin of Anthropic's knowledge-work-plugins repository on GitHub. It sets four requirements for releasing or publishing a Zoom Meeting SDK app on Windows. The release must include the SDK files from `\bin`, it must include the required Microsoft VC++ (Visual C++) runtime libraries, it must not re-sign the protected SDK files, and upgrades must run a cleanup command. That cleanup command is the following:

```cmd
cptinstall.exe -uninstall
```